A medical writer preparing slides wants to repeat which comparison drugs were approved, stopped or flagged, and wonders how far the labels can be trusted. In the developability reference panel of the Binder Gauntlet back-tests (`binder-gauntlet/backtests.md` in anthropics/life-sciences), each protein's "Status" is public record taken from labels and company statements. It is given so the table can be read, and it was not re-verified for that page.

The writer should also avoid presenting the failures as lessons about sequence. The page points out that failures rarely publish sequences. The failures and safety cases it could include failed for reasons no sequence descriptor measures: pre-existing antibodies to a single-chain Fv framework and an intravitreal route, efficacy, and portfolio decisions. On the slides, the statuses belong as unverified public record.